**Q: I sorted our thinking-loss bugs by easiest fix first. A senior dev objected. What's the right ranking?**

Rank by reasoning lost. On Claude API models with preserved thinking (Claude Opus 5.5 and later, for example), an edit to already-sent history invalidates every thinking block after it, so causes differ in how many turns of reasoning they cost. Describe each cause by its `pattern`, its site in the code, whether the edit is deliberate, and the turns of reasoning it costs. These table columns cover it, captioned "ranked by reasoning lost":

```
Pattern | Site (file:line) | Traffic class | Deliberate? | Conversations affected | First-break turn | Reasoning lost (turns)
```